**If a request to Claude Fable 5 gets refused by a classifier, is there a built-in way to try a different model, or is the request just lost?**

There is a parameter for it, named `fallbacks`. It's how developers handle classifier refusals, and it does so by retrying the request on another Claude model. If your application calls Claude Fable 5 (`claude-fable-5` on the Claude API) and you want a refused request to get a second attempt on a different Claude model, `fallbacks` is the feature to reach for. Anthropic's "Refusals and fallback" guide is the place to read how classifier refusals are handled and how to use the parameter in a request.